**Seeing which user a Claude API cost row belongs to**

A person's name, email address and tagged `user_...` ID can be read from a cost row of the Claude API's beta Get Cost By Dimension endpoint (`GET /v1/organizations/analytics/cost`). In the example response, the user Jane Doe appears with `name` set to `"Jane Doe"`, `email_address` set to `"user@example.com"`, `user_id` set to `"user_01WxYzAbCdEfGhJkMnPqRsTu"`, `deleted` set to `false`, and `type` set to `"user_actor"`. The object that carries these five fields is `group.actor`, and `group_by[]=actor` breaks out values per identity.